A command-line tool that translates school lunch menus takes the model name as an argument, so the name arrives in the Java code as plain text. The author wrote a helper whose only job is to wrap that text in the SDK's model type before building each request.

In the Anthropic Java SDK, the builder can do that wrapping. Builder methods that accept enum-like types such as `Model` often have a `String` overload as well, which calls the type's `of(...)` factory method internally:

```java
import com.anthropic.models.messages.MessageCreateParams;

MessageCreateParams params = MessageCreateParams.builder()
    .model("some-new-model") // equivalent to .model(Model.of("some-new-model"))
    .maxTokens(1024L)
    .addUserMessage("Translate this menu into Spanish")
    .build();
```

"Often" does not mean always: where a method lacks the overload, call `of(...)` yourself. The overload is primarily meant for undocumented or not yet supported values, and typed constants remain the preferred choice for values the SDK already knows.